# How to Structure Plate Reader Output as ASM

These steps apply the field classification guide from the instrument-data-to-allotrope skill, which ships in the Bio-Research plugin in `anthropics/knowledge-work-plugins`, to plate reader data bound for the Allotrope Simple Model (ASM).

**1. Translate the columns.** Well becomes `location_identifier`, Sample Type becomes `sample_role_type`, and Plate ID becomes `container_identifier`. The readings map directly: Absorbance/OD to `absorbance` and Fluorescence to `fluorescence`. These mappings derive from the Benchling allotropy library, whose parser source code for the specific instrument is the authoritative reference.

**2. Give each measurement a unique ID.** The guide asks for unique IDs on measurements, peaks, regions and calculated values, following one consistent pattern such as `INSTRUMENT_TYPE_TEST_ID_N`. Such IDs allow tracing in both directions, from calculated results to raw data and from raw data to all derived values.

**3. Move sample fields into `sample document`.** These fields must be nested there: `sample identifier`, `written name`, `batch identifier`, `sample role type` (standard, blank, control or unknown), `location identifier` (a well position such as A1), `well plate identifier` (the plate barcode) and `description`.

**4. Leave the ID and the reading on the measurement.** In the guide's correct example, `measurement identifier` and `absorbance` stay at the top level:

```json
{
  "measurement identifier": "TEST_001",
  "sample document": {
    "sample identifier": "Sample_A",
    "location identifier": "A1",
    "well plate identifier": "96WP001"
  },
  "absorbance": {"value": 0.5, "unit": "(unitless)"}
}
```

**5. Check for flattening.** The guide treats nesting as critical and warns about a common mistake, placing fields straight onto the measurement instead of wrapping them. The record below does that, which breaks schema compliance and loses semantic context:

```json
{
  "measurement identifier": "TEST_001",
  "sample identifier": "Sample_A",
  "location identifier": "A1",
  "absorbance": {"value": 0.5, "unit": "(unitless)"}
}
```